**Q: If profiling can't change where my Claude cost search begins, why bother running it?**

Because it decides where repeat runs go. The round-0 diagnostic looks at output-token share, turns per task and effort sensitivity to predict which part of the model × effort grid holds the winner. An output-heavy, multi-turn, effort-sensitive workload gets its repeat budget near the top rows' low-effort cells. An input-heavy, single-shot, effort-flat workload gets it on the bottom rows.

The entry is fixed under either profile: the highest cost-plausible new-generation tier at low effort. That corner is where a pass and a fail each prune in one clear direction, whatever the workload looks like. When a small model is the likely winner, the staircase walk simply steps down to it quickly.